**Q: How do I tell which part of a Claude for Manufacturing reply is the document I send out?**

Look for the delimiters. The plugin's outbound document check requires every outbound document to be emitted between explicit marker lines, with nothing internal inside them. A customer quote looks like this:

```
=== CUSTOMER QUOTE — SENDABLE ===
…
=== END ===
```

A supplier RFQ (request for quotation) package uses its own opening line:

```
=== SUPPLIER RFQ PACKAGE — SENDABLE ===
…
=== END ===
```

The text between the opening line and `=== END ===` is the document meant for the customer or supplier. These are the two documents from the plugin that leave the plant.